**Q: Recipe360 and recipe360 in the Claude marketplace: same thing, just a capitalization typo?**

No, they are two separate items. The Recipe360 plugin listing in the Claude marketplace on claude.com shows both under "What's included." The first, spelled Recipe360 with a capital R, is a component that runs on the user's computer. The second, spelled recipe360 in lowercase, runs a person's recipes through Recipe360. A recipe, in the plugin's terms, is a repeatable data workflow. So the capitalized name refers both to the plugin as a whole and to the component on your machine, while the lowercase name refers to the item that runs recipes through that component.